**A pairing session on long-running Claude API agents and the prompt cache**

**Junior:** My agent gains a tool halfway through a task, and the next request rewrites the entire cache. Why everything?

**Senior:** The Claude API caches in three tiers: tools, system, messages. An edit takes out its own tier and whatever sits below. Tools come first, so adding, removing or reordering definitions clears all three. A model switch is the only other change that does so on every model.

**Junior:** Is there a way around it?

**Senior:** For tool definitions, system prompt content and `effort`, yes. Leave the top-level request alone and express the change in a system message within `messages[]`, after the part already cached. Tools use `tool_addition` and `tool_removal` blocks, behind the beta `mid-conversation-tool-changes-2026-07-01` or `inline-tools-2026-09-15`, on supported models; Claude Sonnet 5 isn't one.

**Junior:** If a model supports one, does it support all three?

**Senior:** No, they're gated separately. The `effort` form needs the beta `mid-conversation-output-config-2026-07-01` and covers Claude Opus 5, Claude Opus 5.5, Claude Opus 5.6, Claude Sonnet 5.5, Claude Sonnet 5.6, Claude Fable 5.1, Claude Fable 5.2, Claude Mythos 5.1, Claude Mythos 5.2 and Claude Haiku 5.5 (thinking on only).

**Junior:** I also slip in a "stay on task" reminder each turn and remove it from the following request.

**Senior:** Removing it edits cached history, which invalidates the cache. Put the reminder in the user message as a text block following the `tool_result` blocks, and leave every earlier copy where it is. That approach needs no beta.